A content team may want to know whether a piece of writing sounds like the brand, follows the style guide, and lines up with the messaging pillars. Claude Cowork has a skill for that check, available through the Marketing plugin. The skill that reviews content against those three references is called `/brand-review`.